# Decision Guide: Propose, Flag or Append in a `crm-autopilot` Cleanup

During a deal cleanup, the `crm-autopilot` skill in Anthropic's small-business plugin gives Claude different instructions depending on the field and on whether the CRM is HubSpot or Salesforce. The questions below cover stage, amount and notes.

**Does the evidence suggest a stage change?** Flag it and write nothing. Signals include "we signed," "we're moving forward," "we went with [competitor]," or a shift in meeting cadence. HubSpot's `dealstage` is never changed automatically, and the user decides after seeing the evidence. Salesforce's `StageName` is likewise flagged and never written.

**Has the deal size changed?** Evidence is explicit revised pricing in a pricing email, expanded scope in a meeting, or reduced scope that the customer accepted. For HubSpot's `amount`, propose a new figure as current → proposed. For Salesforce's `Amount`, flag only, because that field is never written.

**Is an old note wrong?** The check covers notes or activities older than 90 days that explicitly contradict the deal's current state, for instance "customer is lost" on a deal still in an open stage, or an outdated contract amount. Add a new note that clarifies the current state, and never edit or delete the old one. On Salesforce, where the check reads `Task` and `Event` records against the opportunity, the clarification is a new `Task` with `Status` = Completed.

**How are the Salesforce fields read?** They sit on the `Opportunity` object and are read through the discover → describe → dispatch_readonly flow described in `salesforce-fields.md`. Besides `StageName` and `Amount`, the cleanup reads `NextStep`, `CloseDate` and `LastActivityDate`, where null means that nothing was ever logged.